Two analysts added the same Claude Code plugin. Priya installed it with `/plugin install` and was asked nothing. Tom enabled it later from a list and got a form with several blank fields. They suspect a bug.

Both saw expected behavior from Claude Code's plugin configuration dialog, which collects the values a plugin declares under `userConfig` in its manifest. Within a session, two actions open it, under different conditions:

- Installing with `/plugin` or `/plugin install` opens it when an option marked `required` has no `default` value and isn't set yet.
- Enabling the plugin from the **Installed** tab in `/plugin` opens it when any option isn't set yet.

This plugin's options were all optional, so Priya's install had nothing to trigger the dialog, while Tom's enable step found unset options.